A museum audio-tour writer shows a small lamp beside each gallery's helper agent. The developer switches it on and off by timing gaps between messages, and a dark lamp says nothing about why the helper stopped.

The session stream in Claude Managed Agents (beta) reports this directly for each thread, the isolated event stream in which one agent runs. `session.thread_status_running` means the thread started activity. `session.thread_status_idle` means it is awaiting input or has paused at the session's budget, a spending cap that all threads share. Both include `session_thread_id` and `agent_name`.

Since idle covers more than one situation, the idle event also carries `stop_reason`, in the same shape as `session.status_idle.stop_reason`. Light the lamp on the running event, and on the idle event inspect `stop_reason` before choosing a label. A `budget_reached` value marks a pause at the cap, not a finished gallery script.